**My `instanceof MessageParam` branch never runs anymore (PHP)**

*I build a message, check it with `instanceof` two lines later, and get false. Bug?*

It's intended. With the Claude PHP SDK for API version `2026-10-21`, a message is a `UserMessageParam`, an `AssistantMessageParam`, or a `SystemMessageParam`, and no object is a `MessageParam` itself. That makes `instanceof MessageParam` false. The same change affects signatures: wherever a parameter type or a return type names `MessageParam`, PHP throws a `TypeError`. List the three role classes in its place:

```php
// Before
function send(MessageParam $message): void {}

// After
function send(UserMessageParam|AssistantMessageParam|SystemMessageParam $message): void {}
```